**Troubleshooting: a remote session's `tags` is `{}`**

*Applies to:* the Compliance API remote session endpoints, available to Claude Enterprise organizations.

*Symptom:* You call `GET /v1/compliance/apps/sessions/remote/{session_id}/messages` and read `session.tags`, which is the way to get one session's current tags (user-set labels such as a cost code). The value is `{}`.

*Check 1: project membership.* A session in a project can show empty tags. Don't trust `claude_project_id` in the transcript response for this check, since it is `null` there for every session. Find the session through `GET /v1/compliance/apps/sessions/remote` and read the field in that entry. In the new projects experience, the project's conversation and each thread run as one or more remote sessions. Their list entries have `product_surface` of `claude_projects`, the project's ID (prefix `chan_`) in `claude_project_id`, the project's owner in `user`, and `agent_id` of `null`. A thread on a user's machine may show up as a local session as well, with no field connecting the two records.

*Check 2: encryption and eligibility.* Storage under a customer-managed encryption key can produce `{}`, and so can an organization that isn't eligible for tags.

*Check 3: no tags set.* An untagged session returns `{}` too.

*Tracing a change.* If the session showed tags earlier, look for `ccr_session_tags_updated` in the Compliance API Activity Feed, because polling on `updated_at` can miss tag changes. The activity names the IDs of the tag keys that changed, without key text or values. A move into or out of a project doesn't record it. For a session that a chat continues in, search for `claude_chat_tags_updated`, which is recorded in its place.